**Q: Which versions do I need to run dynamic workflows from Python?**

Dynamic workflows, the Claude Code feature in which Claude writes a JavaScript script that orchestrates many subagents, require Claude Code v2.1.154 or later. The Python Claude Agent SDK bundles the Claude Code CLI that it drives, and `claude-agent-sdk` 0.2.90 and later ship a compatible one. Setting that version floor at install time covers the CLI requirement:

```
pip install -U "claude-agent-sdk>=0.2.90"
```

If you upgrade inside a notebook kernel that already imported an older SDK release, restart the kernel so that Python loads the new one. The feature is available on all paid plans, with Anthropic API access, and on Amazon Bedrock, Google Cloud's Agent Platform, and Microsoft Foundry.